**Get Workspace Member: where do the user and Workspace go in the request?**

I assumed I would send a JSON body naming the user and the Workspace when calling the Claude API's Get Workspace Member endpoint. Is that right?

**Answer:** Both values belong in the URL. Get Workspace Member, one of the beta organization endpoints of the Claude API, takes two path parameters, and each is a string:

- `workspace_id` is the ID of the Workspace.
- `user_id` is the ID of the User.

They fill the two placeholders in the route, with the Workspace first and the User last:

```
GET /v1/organizations/workspaces/{workspace_id}/members/{user_id}
```

Note that both parameters are defined as IDs, so pass the identifier of the Workspace and the identifier of the User.